Property analytics, property climate risk and roof age each have a tool of their own in Cotality's MCP server for Claude. For analytics the tool name is `at-get_property_analytics`, for climate risk it is `at-get_property_climate_risk`, and for roof age it is `at-get_property_roof_age`. What these three share is the `at-` prefix, and no other tool in Cotality's Claude marketplace listing begins with it.